**Q: What numbers did Spotify actually get out of its AI coding agent?**

Anthropic's customer case study on Spotify gives two headline results for the background coding agent that Spotify built on the Claude Agent SDK, Anthropic's collection of tools for building agents on top of Claude Code. The first is a saving of up to 90% of engineering time on complex code migrations, measured against the time engineers would spend writing those migrations manually. That figure is an upper bound for this kind of work, not an average across all engineering. The second is volume: the agent was generating more than 650 pull requests per month, and that count refers to pull requests that were merged into production.